During review, a pull request for a tide-table assistant looks harmless: a short subclass that measures each browser call and changes nothing else. The parent driver serves only `navigate`, `screenshot`, and `get_page_text`.

The change has a side effect in the browser toolset of Claude Platform's Python and TypeScript SDKs (beta). Normally a member, meaning one browser action, is sent to the API as disabled when the driver doesn't implement it. Any override of `execute`, even one that only traces, makes the SDK count every member as implemented. Claude is then offered every member that's on by default, including ones this three-member driver can't serve.

The reviewer should ask for those members to be turned off with `configs` before the subclass is used. In Python, one entry looks like `configs={"zoom": {"enabled": False}}`, and each other unserved member that's on by default needs a matching entry.